Computational biologists, bioinformaticians, research scientists and principal investigators (PIs) are the primary users that Anthropic lists for one of its Claude products. Domain capabilities come included with that product, spanning fields that include cheminformatics, structural biology, proteomics, single cell and genomics, among others. The product is Claude Science, the application for the digital steps of research that Anthropic's product guide calls the surface built for scientists.